Each container of the tunnel stack in the MCP tunnels quickstart (Claude Platform, research preview) depends on a value from the Claude Console. The proxy needs the tunnel's hostname, for example `abcd1234.tunnel.anthropic.com`, both in its server certificate and in `tunnel_domain`; the shell variable for it is `TUNNEL_DOMAIN`. The `cloudflared` container needs the token held in `TUNNEL_TOKEN`. After opening the tunnel in the Console, a developer finds them under **Connection**, labeled **Domain** and **Token**, with an eye icon that reveals the latter.